**Four ways a Claude Code hook can decide on a tool call**

Before a tool runs in Claude Code, a hook can let it through without the permission prompt (subject to exceptions), stop it, request the user's confirmation, or end the turn so the tool resumes later. Those outcomes are `"allow"`, `"deny"`, `"ask"` and `"defer"`, the last of which works only in non-interactive mode started with `-p`. The `PreToolUse` event returns them nested in `hookSpecificOutput` rather than in a top-level `decision`, under the key `permissionDecision`:

```json
{
  "hookSpecificOutput": {
    "hookEventName": "PreToolUse",
    "permissionDecision": "deny",
    "permissionDecisionReason": "My reason here"
  }
}
```